Some Claude Platform functionality is available before it becomes part of the standard API, including experimental features and new model capabilities. Reaching it takes a beta header. Outcomes illustrate the pattern: this Claude Managed Agents feature provisions a grader that scores an agent's artifact against a rubric and feeds the explanation back for another iteration. Because outcomes are in beta on every model, they depend on such a header, and its value is `managed-agents-2026-04-01`.